A 3D-printing service sends helper agents to examine folders of slicer configuration files on the shop's workstation. Two things are unsettled. The helpers answer in chatty paragraphs that someone retypes into a table, and the developer has not decided how they should run commands against those files.

Claude Platform's orchestration mode example, where a main agent fans work out to parallel subagents, covers both. Each subagent is given a tool named `report_findings`, so its results arrive as structured JSON instead of prose and the program can fill the table directly. For shell access, the example uses `bash_20250124`, the Anthropic-defined bash tool, and runs it locally, which for this shop means the workstation holding the files.

The Python version also sets a bash timeout and a size limit for tool results:

```python
BASH_TIMEOUT_SECONDS = 60
TOOL_RESULT_MAX_CHARS = 8000
```